Sofia maintains an automation agent for a small design studio. One partner's tool server rejects unauthenticated calls, offers no pointer in its response, and has nothing at either standard metadata address. A colleague suggests guessing further URLs until something answers.

The example discovery flow in the Model Context Protocol (MCP) specification, version 2026-07-28, shows a different ending. It applies when three lookups have all come up empty: the 401 response had no `resource_metadata` URL in a `WWW-Authenticate` header, the sub-path address such as `/.well-known/oauth-protected-resource/mcp` was not found, and the root `/.well-known/oauth-protected-resource` was not found either. At that point the MCP client has two options, which are to abort or to use pre-configured values. For Sofia, that means her agent either stops the connection attempt or relies on values that she set up in advance for this partner's server.